**Is Claude Code just the regular Claude chat with a different name? I already use the web chat and can't tell what I'd gain.**

They are different tools built on the same underlying models. Claude Code is a coding agent: it reads your repo, edits files and runs commands. You can reach it as the "Code" tab in Claude Desktop, in your terminal, or inside your editor through extensions for VS Code and JetBrains IDEs such as IntelliJ and PyCharm. The extensions have the same features, embedded in the editor instead of a separate terminal.

Chat in Claude, whether on the web, in Claude Desktop or on mobile, is meant for conversations and one-off questions. Use chat to ask something, and use Claude Code when you want work done in a repository.